Disabling directory sync changes what Anthropic's Compliance API reports about provisioning: a configured SCIM (System for Cross-domain Identity Management) mode stops being shown. Turning off code execution has a similar knock-on effect, forcing the network egress value to `false`. These dependencies are visible because the effective organization settings endpoint, `GET /v1/compliance/organizations/{org_uuid}/settings`, returns what is enforced. The affected rows are `sso_provisioning_mode` for the first case and `code_execution_network_egress_enabled` for the second.